**Choosing a Claude Agent SDK feature by need**

To reach a database, a browser, an API or another external system from a Claude Agent SDK agent, connect an MCP server. An agent that must keep context across multiple turns calls for sessions. Code of your own that should execute before or after a tool call belongs in a hook. Deciding what the agent may do, and at which points it has to get approval, is handled by permissions.